An operations analyst named Tobias is reading logs from a desktop automation built on the Claude API. He sees a long run of clicks and key presses and wants to know who asked for each one.

The field that answers this is `caller`. In the Claude API beta Messages reference, the computer toolset's tool use blocks, the objects that record a call to an action such as `double_click`, `hold_key`, `key` or `left_click_drag`, carry an optional `caller` of type `BetaToolUseCaller`. Its description reads: "Which party invoked the tool call: the model directly, or a server tool on its behalf."

Tobias asks for `caller` to be logged beside each block's `id` and `name`, which lets him separate direct calls from calls made through a server tool. Since `caller` is optional, the logging code also has to accept blocks that arrive without it.